Signing in from Claude Code's screen for background sessions became possible in v2.1.198, when agent view, a research-preview feature, began running `/login` and opening the sign-in dialog. That version also started refusing one pairing of command-line flags. A launch that added `-p` or `--print` to a background start was rejected with an error, so neither flag works together with `claude --bg`.